**I keep seeing "error code" mentioned for the Claude API. Isn't that just the HTTP status, or maybe `error.type`?**

It's a third, separate value. An error code such as `enforced_spend_limit_reached` sits inside the error response at `error.details.error_code`, and some errors don't have one, so don't assume it's present. In the latest Python SDK, `anthropic.APIStatusError` gives you each piece under its own attribute:

```python
except anthropic.APIStatusError as e:
    print(e.status_code)  # HTTP status
    print(e.type)  # error.type
    print(e.error_code)  # error.details.error_code if any
    print(e.details)  # error.details if any
```

So `e.status_code` is the status, `e.type` mirrors `error.type`, `e.error_code` is the code, and `e.details` returns the entire `error.details` object when the response includes it.